A freelance developer named Priya is about to hand a finished Node project to a client. She wants to have its dependencies checked for known security problems and some protection in place while the app runs, and she would like one step that covers both.

The `setup` skill, one of two skills in the Patchstack plugin for Claude, covers that work. The Claude marketplace listing says it sets up Patchstack in the current JS/Node project, and it describes three parts:

1. It checks the project's packages for known vulnerabilities.
2. It adds runtime protection.
3. It gives the person one link to connect their Patchstack account.

Since `setup` acts on the current project, Priya uses it while working in the client's project. The single link it provides is how she connects her Patchstack account.